"Can we see what the agent changed in the seating notes, and undo it?" asks the product lead of a wedding-planning service. The developer was about to mirror the notes into a version-control repository to answer both questions.

The agent runs on Claude Managed Agents and keeps those notes in a memory store, so memory versions cover the need. They are immutable snapshots, one per change, meant for audit and rollback. Three operations sit under `/v1/memory_stores/{memory_store_id}/memory_versions`:

| Operation | Request |
| --- | --- |
| ListMemoryVersions | `GET` on that path |
| GetMemoryVersion | `GET .../{version_id}` |
| RedactMemoryVersion | `POST .../{version_id}/redact` |

For an undo, the developer lists versions, reads the earlier `content` with GetMemoryVersion, and writes it back using UpdateMemory (`POST /v1/memory_stores/{memory_store_id}/memories/{memory_id}`). These beta endpoints take `anthropic-beta: agent-memory-2026-07-22` and return a 400 if `managed-agents-2026-04-01` is sent too.